Claude Cowork is the tool to reach for, ahead of the Claude add-in for Microsoft 365, when work draws on many sources and ends in a deliverable. Typical cases include building a brief from twenty source files, assembling a report from a CRM and three Slack channels, and running a workflow on a schedule.